Project Glasswing, an effort during which Anthropic used Claude to find vulnerabilities, grew in mid-2026. In "Expanding Project Glasswing," an article dated June 2, 2026, Anthropic announced that it was extending the project to approximately 150 new organizations. Those organizations were in more than fifteen countries.